**I'm happy for my agent to read files freely, but I want to approve each shell command before it runs. Can that be set per tool?**

It can, through the optional `permission_policy` field on a built-in tool override in Managed Agents (Claude API `POST /v1/agents`, beta header `managed-agents-2026-04-01`). There are three policy types. With `always_allow`, calls are approved automatically and no user confirmation is requested. With `always_ask`, the user must confirm a call before it executes. With `auto`, the server makes the decision for each call. Your setup pairs the first two:

```json
{
  "type": "agent_toolset_20260401",
  "configs": [
    {"name": "read", "permission_policy": {"type": "always_allow"}},
    {"name": "bash", "permission_policy": {"type": "always_ask"}}
  ]
}
```

The policy is an object with a `type` key, as shown.